Claude Opus 5.6 has no fast mode rate limit to itself on platforms where Claude Opus 5.5 also has fast mode: the two models share one. Fast mode is the Claude API option selected with `speed: "fast"`, and its rate limits are separate from standard rate limits. For Claude Opus 5, fast mode is in research preview.